**MCP Inspector requirements**

The MCP Inspector, the tool for testing and debugging Model Context Protocol (MCP) servers, requires Node.js 22.23.4+, 24.22.1+ or 26.12.1+. With one of those versions present, it needs no installation step, because it runs directly through `npx`. The command below starts it in its default mode, the browser-based Web client.

```bash
npx @modelcontextprotocol/inspector
```